**Avoiding guessed field names when editing the Linear bridge**

So that SDK calls use real field names rather than guesses, the Linear × Claude Managed Agents quickstart gives Claude one reference to check before writing or editing them. According to the project's CLAUDE.md, loading that reference is step one of any request to set up, fix or debug the bridge. It spans the whole Managed Agents API, covering agents, sessions, environments, events, webhooks, outcomes, multiagent, vaults and memory stores, and its `shared/managed-agents-*.md` docs give the exact shapes. The skill that loads all of this is `/claude-api`.